**`beginCallTool` in the SEP-1686 pseudocode**

`beginCallTool` is a new low-level client method sketched in non-normative TypeScript-style pseudocode, written against the v1 SDKs, in the Model Context Protocol (MCP) proposal SEP-1686 (created 2025-10-20). It starts a tool call and returns a `PendingRequest`. The host then awaits `pending.result`, assuming tasks are supported, while the fallback case is handled internally.

```typescript
const pending: PendingRequest<CallToolResult> = await client.beginCallTool(
  {
    name: "analyze_dataset",
    arguments: { dataset: "large_file.csv" },
  },
  CallToolResultSchema,
  {
    keepAlive: 3600000,
  },
);

const result = await pending.result({
  onTaskStatus: async (task) => {
    await sendLatestStateSomewhere(task);
  },
});
```

The proposal is a historical record of experimental tasks in the `2025-11-25` specification.